**A teammate wants my results from `drop_block_probe.py`. Is the JSON report okay to pass along, or does it leak the chats?**

The `--json` output can be shared after one check: search it for part of your API key or token first. The probe replays captured conversations against the Claude API to measure preserved-thinking breaks, meaning `thinking` blocks dropped or rejected because earlier history changed, on models such as Claude Fable 5.1 and Claude Sonnet 5.5. Its JSON report contains request ids, statuses, entries, headers, digests, token counts and file names. No message content is included. That applies to the probe's JSON report only. The capture files hold full conversations, and the output of `prefix_diff.py` quotes changed content.